Following what agents are doing can mean subscribing to lifecycle events or narrowing down a set of records. A May 6, 2026 release addressed both for Claude Managed Agents, the beta harness that runs Claude as an autonomous agent. For narrowing, it offered a status filter on sessions and type or creation-time filters on events, among further filtering and sorting options. For subscribing to session and vault lifecycle events, it introduced webhooks.